A genealogy app lets hobbyists upload transcribed parish registers, ship manifests and family letters, then ask who an ancestor's siblings were. Each request to Claude Opus 5.6 runs well past 20k tokens. The developer pastes everything in as one unlabeled mass beneath the question, and the answers are disappointing.

Long context prompting covers this case. For large documents or data-rich inputs of 20k+ tokens, current Claude models (Claude 4.6 and later, and Claude Haiku 4.5) benefit from three structural changes:

1. Move the registers, manifests and letters to the top of the prompt, above the query, instructions and examples.
2. Wrap each file in `<document>` tags, with `<source>` and other metadata subtags next to `<document_content>`.
3. Ask Claude to quote the relevant passages before it answers, which helps it focus on those passages and ignore the rest.

All three are changes to the prompt text itself.